Your own back end is where calls to the Claude API belong, including calls made with the Anthropic TypeScript SDK. Browser code is the wrong place for them because it is readable: any visitor who can open the page can copy a credential out of it. A copied credential then works for everything that it permits, whatever the page itself was built to do. The rule has no exception for internal tools.